Model support for task budgets, the beta feature (header `task-budgets-2026-03-13`) that gives Claude an advisory token budget for an agentic loop, covers these model IDs, grouped by family:

* Fable: `claude-fable-5-2`, `claude-fable-5-1`, `claude-fable-5`
* Mythos: `claude-mythos-5-2`, `claude-mythos-5-1`, `claude-mythos-5`, `claude-mythos-preview`
* Opus: `claude-opus-5-6`, `claude-opus-5-5`, `claude-opus-5`, `claude-opus-4-8`, `claude-opus-4-7`
* Sonnet: `claude-sonnet-5-6`, `claude-sonnet-5-5`
* Haiku: `claude-haiku-5-5`

That makes fifteen supported models on Claude Platform.